Say that you run ten agents on a self-hosted Claude Managed Agents server and two of them should stay out of risk detection, the session review feature. Clear their checkboxes while you are still choosing agents. The next step starts a check immediately, which passes recent session content to your inference provider at your expense. That step is the click on **Turn on for all agents**, so the exclusions have to be made ahead of it.